**Side by side: environments and agents in the Managed Agents Rust API**

A Managed Agents (beta) session refers to two resources by ID: an agent, which defines the model, system prompt and tools, and an environment, where the work runs. The Anthropic Rust SDK treats them alike in some ways and differently in others.

| | Environment | Agent |
|---|---|---|
| Method group | `client.beta().environments()` | `client.beta().agents()` |
| Types module | `anthropic::types::beta::environments` | `anthropic::types::beta::agents` |
| Params type | `EnvironmentCreateParams` | `AgentCreateParams` |
| Construction | `::new("my-dev-env")` | `::builder().name("Coding Assistant").model("claude-opus-5-6").build()` |
| Chained next | `.config(...)` | `.system(...)`, `.add_tool(...)` |
| Result of `.create(params).await?` | value with `id` | value with `id` |

**Where they match.** Both `create` calls are async, and both return a value whose `id` field should be stored. Both follow the crate's naming rule, in which `client.beta().<resource>()` uses types from `anthropic::types::beta::<resource>`. The rule extends to other resources, such as `vaults`. The crate's `api.md` and its Rust code give the exact names. Both resources are also best defined outside application code, as version-controlled files that `ant apply` syncs.

**Where they differ.** The environment's params accept a name immediately, whereas the agent's params are assembled by a builder and extended after `.build()`. A cloud environment with limited networking also nests its configuration: a `BetaLimitedNetworkParams` sits inside a `BetaCloudConfigParams`, which sits inside the create params.

```rust
let network = BetaLimitedNetworkParams::new();
let params = EnvironmentCreateParams::new("my-dev-env")
    .config(BetaCloudConfigParams::new().networking(network));
let environment_id = client.beta().environments().create(params).await?.id;
```